**`--webhook-public-address <url>` (MCP Inspector web client)**

`--webhook-public-address <url>` is a web-only MCP Inspector flag that names the public base URL where MCP servers reach the Inspector's Events webhook receiver. The URL is usually a tunnel that you run yourself. The Inspector appends `/webhooks/events` to the value unless the value already ends with that path. When the `MCP_WEBHOOK_PUBLIC_ADDRESS` environment variable is also set, the flag takes priority over it.